**Governing law and the playbook in vendor-agreement-review**

The commercial-legal plugin's `vendor-agreement-review` skill, in Anthropic's claude-for-legal repository, points out that the playbook positions it applies reflect one jurisdiction: the one recorded under `Governing law and venue` in `~/.claude/plugins/config/claude-for-legal/commercial-legal/CLAUDE.md`. The playbook is the team's own set of contract positions. Legal rules and enforceability vary materially by jurisdiction, so the skill tells Claude to flag in the memo any deal that implicates a different governing law or a choice-of-law question, since the analysis may not transfer as written.